LlamaParse, a plugin that connects Claude to the LlamaParse document service, is said by its Claude marketplace listing to be especially helpful when a document contains embedded visuals. Charts, images, and tables are the three examples named. According to the listing, these elements "require structured visual parsing to extract accurate numbers", which is the reason it gives for using LlamaParse on such documents.